Rosa, who handles communications for a youth sports league, has asked for a blog post about registration and wants to know what she will get besides the text, and how to ask for changes.

The draft-content skill in the marketing plugin of Anthropic's anthropics/knowledge-work-plugins repository specifies the output. Claude presents the draft with clear formatting and then adds three things. The first is a brief note on what brand voice and tone were applied. The second is any SEO (search engine optimization) recommendations, which apply to web content such as Rosa's post. The third is suggested next steps, such as "Review with your team", "Add customer quotes" or "Pair with a visual".

Claude is then to ask: "Would you like me to revise any section, adjust the tone, or create a variation for a different channel?" Rosa requests her changes in reply.